**Q: Can a stop hook in Claude Code be driven by a prompt? And if so, do I get to pick which model evaluates it?**

Both are possible, and they arrived in separate releases. Claude Code 2.0.30, dated October 30, 2025, added prompt-based stop hooks. About two weeks later, version 2.0.41 (November 14, 2025) added a `model` parameter to those prompt-based stop hooks, which lets you specify a custom model for the hook evaluation. If you only need the prompt-based hook, 2.0.30 is the release that introduced it. Choosing the evaluating model through `model` came with 2.0.41. Running `claude --version` shows which version you have installed.